**What are all my options for `agent:` in `client.beta.sessions.create`? Ruby SDK, Claude Managed Agents.**

There are three:

1. A plain ID, `agent: agent.id`.
2. A typed hash that names the agent's version along with its ID.
3. The `agent_with_overrides` form, which overrides the agent's `model`, `system_` or `tools` for that session only.

The second form in a full call:

```ruby
session = client.beta.sessions.create(
  agent: {type: "agent", id: agent.id, version: agent.version},
  environment_id: environment.id
)
```

Whichever you choose, the agent must already exist, so `client.beta.agents.create` comes first. In the snippet, `agent` is what that call returned, and `environment` came from `client.beta.environments.create`. Use the overrides form when a single session should differ from the agent's own settings.